Existing sessions carry on normally, yet no fresh session can be created against the same agent ID. In Claude Managed Agents, that combination describes an agent that has been made read-only for good. The sessions that were already using it are not stopped, so work in progress continues, but the agent is closed to all future sessions and nothing reopens it. The state is called archived, and an agent reaches it through the permanent `POST /v1/agents/{id}/archive` call.